Letting members ask for a blocked directory connector again means lifting its block. In a Claude Enterprise organization, the block goes away when an owner enables the connector in claude.ai, and also when the connector's Connector Request is approved. The direct way to remove a Connector Request Block in the beta Connectors API is the Delete Connector Request Block endpoint.